A developer may prefer that something other than the working agent judge whether a Claude Managed Agents session has produced the wanted result. The platform supports this with a separate grader, which uses a rubric to check the agent's work until the target is met. The target result, together with its rubric, is what you define as an outcome for the session.